**Watching for incidents that have no URI**

Dana maintains a Model Context Protocol (MCP) server for her company's on-call system. To tell agents about new incidents, she invented a placeholder resource and sends `notifications/resources/updated` whenever something breaks. That notification only says that a URI changed, so clients have to guess what happened.

The MCP Events Extension (SEP-3415, created 2026-10-05, status Final) fits her need. Events are a primitive separate from resources, meant for domain-specific occurrences that do not map to a specific resource. Dana can list an incident event type through `events/list`, with an `inputSchema` for subscription arguments and a `payloadSchema` for the data delivered.

Her real resources need no changes, because `notifications/resources/updated` is unchanged. A server MAY implement resource watching through events, but the two mechanisms are independent of each other.